"A guide to the anatomy of effective commerce agents," published by Anthropic on September 2, 2026 and written by Ali Shazal and Matthew Koen, reports that most commerce-agent eval suites its authors had observed were heavy on clean-state cases. A clean-state case is a test that begins with no difficult conversation history behind it. The authors advise teams to make sure that a share of their cases starts instead from long, messy, or contradictory histories.